Claude Opus, in its newest version and at its default effort level, is where most agent workloads on Claude Platform should start. Effort is a lever that trades cost for intelligence. Treat this choice as a baseline and measure it on your own workload. If you then want to try other candidates, check each model's requirements first, since some models, such as Claude Fable 5.2, have data retention requirements.